An engineering lead has sat through too many agent demos in which everything works on the first attempt. She wants examples where something can actually go wrong.

Every fixture (sample input) in `managed_agents/example_data/`, the example data for the Claude Managed Agents notebooks in Anthropic's claude-cookbooks repository, has at least one small trap or wrinkle planted in it. The directory's overview gives three examples:

- a dependency between two bugs
- a stale documentation file that disagrees with the code
- a receipt that sits right on the edge of an approval threshold

Anthropic states the reason directly: "The goal is to give the agent something to actually grapple with rather than a toy that always succeeds on the first try." Because the fixtures take only a couple of minutes to read, the lead can find each trap herself and then watch how the agent handles it.